SEP-2133 (created 2025-01-21) places a firm backwards compatibility duty on Model Context Protocol (MCP) extensions, the optional additions that go beyond the core protocol. Each extension MUST consider and account for backwards compatibility in its design. The requirement runs along two lines: across core protocol versions, and across versions of the extension itself. It exists because individual extensions can have compatibility concerns even though the framework is purely additive. SEP-2133 is Final and historical, so the current MCP specification is authoritative.